A two-person startup has rewritten its internal tool in a new language but never had tests, so the founders can't show that the new version matches the old. Mike Krieger, co-lead of Anthropic Labs, used an approach that fits this case when he moved a Python codebase to 165,000 lines of TypeScript with Claude Code, one of the Anthropic migrations done with Claude Fable 5, Claude Opus 4.8 and dynamic workflows. As Anthropic described on July 16, 2026, he had Claude create a small script that ran 7 real-world scenarios against both the new port and the original Python codebase, then diffed the results. Each failing scenario got its own fix agent. The loop ran until all seven passed. Anthropic says the approach matters because many developers won't have a built-out or ported test suite.